**My retry wrapper backs off and resends on `thread_fingerprint_mismatch`. Shouldn't that clear it eventually?**

Waiting isn't one of the remedies. This 400 comes from message threads (Messages API beta, header `message-threads-2026-08-12`), where certain fields are fixed for the life of a thread. You have two options. If the change was accidental, keep the fixed fields the same from request to request. The top-level `cache_control` is one fixed field, and on the Claude API server-side `fallbacks` goes on every request or on none (its value may change). If you want the change, start a new thread by sending the full conversation with `"thread": {"type": "create"}`. The rejected request used no tokens and left the thread unchanged.